No agent text appears on screen, and a tool call marked `"ask"` stays paused: these are the symptoms of a TypeScript client for Claude Managed Agents (beta) that executes custom tools through the SDK and has no event loop of its own. Showing messages, sending the `user.message` and answering paused calls with `user.tool_confirmation` all require a streaming loop written by the developer and run in parallel. The helper that leaves those jobs undone by design is the session tool runner, `client.beta.sessions.events.toolRunner`, which complements the loop and cannot replace it.